An e-discovery project manager needs a fresh place in RelativityOne for an incoming project. Before making one, he wants to see what his team already has and which templates are available.

The Relativity plugin for Claude lists managing workspaces among its purposes, and five tools cover the basics. Three of them are for looking:

- `relone_list_workspaces` lists RelativityOne workspaces.
- `relone_get_workspace` gets a single workspace.
- `relone_list_workspace_templates` lists workspace templates.

The other two make changes: `relone_create_workspace` creates a workspace and `relone_edit_workspace` edits one.

His first question, about what exists, maps to `relone_list_workspaces`, and his second, about templates, maps to `relone_list_workspace_templates`. The new workspace itself is a job for `relone_create_workspace`, with `relone_edit_workspace` available for later adjustments.